The **Plugins** card sits on the **Tools and access** tab of a channel's Configure page in Claude Tag (Claude in Slack). It lists the plugins available to Claude in that channel; a plugin bundles one or more skills that teach Claude a tool or a process. Members can add plugins from the card unless an admin has restricted editing to admins. Entries are split into two groups: **Added by your admin**, which members can't remove, and **Added by members**, which members can remove.